**How do I make Claude return exactly three suggestions in an array?**
*First week with this. I set `minItems` to 3 and `maxItems` to 3 and the call failed.*

Both settings are outside what structured outputs allow. This Claude API feature holds a response to a JSON Schema, and for arrays it supports a single constraint: `minItems`, set to either 0 or 1. A `minItems` of 3 returns a 400 error, and so does every other array constraint, `maxItems` included.

The most you can require at the array level is a non-empty list:

```json
{ "type": "array", "items": { "type": "string" }, "minItems": 1 }
```

An exact count of three has to be verified in your code. On Claude 5.5 and earlier models, some rules and limits differ.